**Decision guide: should you install Explanatory Output Style?**

Explanatory Output Style is a plugin in the Claude marketplace that has Claude explain aspects of your code while writing it. Four questions help determine whether it fits your work.

*Do you want to learn a codebase while tasks get done?* That is the use the plugin is built for. When it is enabled, its listing states, Claude supplies 2-3 key educational points about your codebase as it writes code, so learning happens alongside the work.

*Are you looking for general programming lessons?* If so, the plugin is a poor match. Its insights leave generic programming concepts aside and concentrate on design trade-offs, pattern conventions and the implementation choices particular to your codebase.

*Is token usage a concern?* The listing carries an explicit warning on this point: the additional instructional output raises token usage. A developer who wants to keep usage low has to weigh that increase against the value of the explanations.

*Does it matter to you who made the plugin?* Explanatory Output Style holds the Verified developer tier. Verified plugins come from developers whose identity Anthropic has verified. The marketplace files this one under two categories, Engineering and Code.

Taken together, the plugin suits someone who wants a few project-specific explanations with their code and accepts higher token usage in exchange. It suits less well a person seeking generic instruction or trying to minimize tokens.